Searching, reading and updating Jira or Confluence from Claude is possible with the Atlassian permissions a user already holds. The same applies to Bitbucket, Loom and other apps from that company. One plugin covers them all: Atlassian, available in the Claude Marketplace, where plugins serve to connect a team's apps, data and tools to Claude.